One hour is the shortest expiry that can be set on a file in the Claude Files API, and 90 days is the longest. Expressed in the required unit, whole seconds measured from the moment of upload, those limits are 3,600 and 7,776,000. A Java developer using `client.files()` in Anthropic SDK 2.56.0 or later, with no beta header, chooses a value in that range through `expiresInSeconds`.

```java
client.files().upload(
    FileUploadParams.builder()
        .file(Paths.get("/path/to/doc.pdf"))
        .expiresInSeconds(3600L)
        .build());
```